**Zoom Video SDK on Android, iOS, macOS, and Unity: what rollout process does the Zoom plugin for Claude suggest?**

The Zoom plugin's guide "Native Video SDK Multi-Platform Delivery", found in Anthropic's knowledge-work-plugins repository, recommends a delivery model in four steps. First, standardize the backend token service contract. Second, keep the session state machines consistent across platforms. Third, version-lock each platform release and run compatibility checks before rollout. Fourth, maintain a fallback plan for each platform to handle APIs that get renamed or deprecated. Those fallback plans are meant to be per platform rather than one shared plan, and the compatibility checks come before a release goes out.